While Claude drafts a long product description in Yuki's shop-management tool, a merchant types "make it shorter" and then presses Stop. Yuki's code resends that note after every stop, on the assumption that stopping wipes whatever was waiting.

The resend is unnecessary. Her tool uses streaming input in the Agent SDK, which keeps a session open for several messages, and Stop calls `interrupt()` on the TypeScript `Query` object or the Python `ClaudeSDKClient`. The interrupt ends the response in progress with an `error_during_execution` result. Messages that were sent before the interrupt and that Claude had not yet read are kept, and they reach Claude once the interrupted response ends.

The merchant's note is therefore delivered without extra code. Yuki also should not treat `interrupt()` as a way to withdraw messages already sent.